**Q: Claude Models on Google Cloud (Anthropic managed). Certain flagged messages 404 in the Safety Cases API no matter how often I retry. Causes?**

Beyond expiry, no longer being flagged, or absence from all your Safety Cases, four causes are possible on your platform and equally on Claude Platform on AWS:

* The message was sent with a user profile.
* It was sent before the workspace began using its safety data bucket.
* It was sent before message reads (requests to read a flagged message) became available on your platform.
* No stored copy of it exists.

The last case has two possible outcomes: reading a message that lacks a stored copy may return a 404 error, or it may return no content, with `details.content` set to `null`.